`RBACGroupMember` is the object that the Claude API's Add RBAC Group Member endpoint returns after adding a User to an RBAC Group. It has five fields: `type`, `created_at`, `email`, `rbac_group_id` and `user_id`. The endpoint is called with `POST /v1/organizations/rbac_groups/{rbac_group_id}/members` and is part of the RBAC Groups API, which is available to Claude Enterprise organizations only.